`session`, `data`, and `next_page` are the top-level fields returned by the Claude Compliance API local session messages endpoint, which Claude Enterprise organizations use for sessions on users' machines. `data` is the paginated message array and `next_page` is the pagination cursor. `session` is an envelope of type `compliance_local_session` with eight metadata fields:

```json
"session": {
  "type": "compliance_local_session",
  "id": "clls_01HxKpLmNoPqRsTuVwXyZaBc",
  "organization_uuid": "9a1e0000-0000-0000-0000-000000000000",
  "workspace_id": "wrkspc_01SvYKoWVRVHoEbwESNvzYdR",
  "user": {
    "id": "user_01GpKpLmNoPqRsTuVwXyZaBc",
    "email_address": null
  },
  "product_surface": "cowork",
  "created_at": "2026-07-09T14:02:11Z",
  "updated_at": "2026-07-09T14:02:38Z",
  "tags": {
    "cost_code": "CC-4410"
  }
}
```